**Q: A teammate said there's a checkbox for the plugin when you connect PagerDuty to Claude Tag. My form doesn't show one. Did I miss something?**

Nothing is wrong, since there are two routes to the PagerDuty plugin. When the connect form offers to include the plugin, you leave that box selected. When the form doesn't offer it, as in your case, you add the plugin yourself on the **Skills and plugins** tab of the Claude Tag settings, at https://claude.ai/admin-settings/claude-tag?access=plugins.

Don't skip it. The plugin comes from Anthropic's plugin marketplace and is paired with the connector so that Claude knows how to call the PagerDuty API.